Re-sending an entire conversation on every Claude API call means uploading all of it each time and having the API handle it again before the model starts. From a conversation's second call onward, a client can transmit just the messages that are new. The feature that allows this is the message thread, and the request field for it is `thread`.